**Giving the model a hint about an MCP resource**

A server author who wants a language model to grasp what a resource is for can attach a short explanation of what it represents. In the Model Context Protocol (MCP) 2026-07-28 schema, clients can draw on that explanation to help the LLM understand which resources are available, much like a hint. A file named `main.rs`, for instance, might be explained as "Primary application entry point". Supplying this text is not required. It goes in the `description` field of the `Resource` object.